"Always start a workflow run" is a poor instruction for an agent in Claude Managed Agents (beta), because it is unconditional. A better line names the situation, for example "Start a workflow run when a task involves hundreds of documents." Having no such line in the `system` prompt is also a mistake once dynamic workflows are on. The prompt tells the agent when to start a run, whereas the ability to start one comes from the `workflows` setting.